# Model names, model settings and token limits in Claude Code 2.1.330

Claude Code, Anthropic's agentic coding tool, takes a model name in several places, and version 2.1.330 adjusted how some of them are treated.

One adjustment concerns names that Claude Code does not recognize. Claude Code has a full system prompt and a shorter one, and unrecognized model names get the shorter one. With 2.1.330, this treatment also covers unrecognized names that contain "sonnet" or "haiku". Anyone who wants the full system prompt for every model can set an environment variable:

```bash
CLAUDE_CODE_SIMPLE_SYSTEM_PROMPT=0
```

A second adjustment limits the reach of a skill's `model` setting. When Claude runs a skill that has this setting, subagents, forks, compaction and `/recap` are left on the session's model. Skills marked `context: fork` are excluded from this change.

Prompt hooks have a `model` field too. Since this release the field accepts model aliases, such as `haiku` or `sonnet`.

The last item reverses a decision made one release earlier. Claude Code has an automatic retry for the case in which `max_tokens` exceeds the limit of a model or a gateway. Version 2.1.329 removed that retry, and version 2.1.330 reverted the removal, so the automatic retry is present again in 2.1.330.